# Code review: a summarizer for Compliance API activities

This Python function turns items from `GET /v1/compliance/activities`, already parsed into dictionaries, into one-line summaries. It covers MCP tool policy changes and the Claude Meetings assistant, which joins meetings as a separate participant and writes notes.

```python
def summarize(a):
    if a["type"] == "mcp_tool_policy_updated":
        return f"Tool {a['tool_name']}: {a['action']}"
    if a["type"] == "meeting_assistant_updated" and a["action"] == "paused":
        return "A member paused the assistant"
    if a["type"] == "meeting_assistant_stopped":
        return f"Service stopped the assistant: {a['cause']}"
```

**The tool name.** A value of `*` in `tool_name` refers to the default for the entire MCP server. Printing "Tool *" hides that. Branch on the asterisk and say "server-wide default".

**The policy action.** Indexing `a['action']` is unsafe, because the field is optional and stays unset for ordinary restriction changes. It reads `"reenabled"` when the change lifted the organization-wide block on the server, which is the block a HIPAA configuration places. The value `"unspecified"` can also appear. Use `a.get("action")` and give `"reenabled"` its own message.

**The pause message.** It makes two claims the record does not support. Both `paused` and `resumed` log a request, and that request may not take effect. The actor is not always a member either: when someone in the meeting asked the assistant itself to pause, the actor is the system. "Pause requested" is accurate.

**The stop message.** A `meeting_assistant_stopped` record can come from a member or from the service. If a member stopped the assistant from the app, `cause` is absent and this line fails. Only service stops carry `asked_to_leave`, `participants_not_verified`, `service_ended` or `unspecified`:

```python
cause = a.get("cause")
return f"Service stop: {cause}" if cause else "Stopped by a member"
```